**Q: I've heard I should try tuning effort before I switch Claude models. Does Anthropic's workshop material actually say that?**

It does. The Building blocks workshop README in `anthropics/cwc-workshops` calls effort, which is generally available, "the dial to reach for before you reach for a different model."

Its program `05_effort.py` lets you test the idea. It takes one prompt with five planted mistakes and runs it on one model at `low` effort and again at `high`. Compare the seconds and output tokens on each header line, and check whether `low` missed anything on your run. To try other settings, change `LEVELS`; the README suggests `("medium", "xhigh")`.